Order of operations is the open question on a pull request at a sports-statistics company. The draft script swaps the credential for the company's own match-report workers, and a reviewer asks at which point the old one may be cancelled.

It goes last. For workers that you run yourself against a self-hosted Claude Managed Agents server, rotate the environment key in this sequence, using the admin CLI `cma-server-admin` from the top of the release archive:

1. Create a new key for the same environment with `mint-key`.
2. Set the new key as `ANTHROPIC_ENVIRONMENT_KEY` for each process that polls, and restart that process.
3. Revoke the old key with `revoke-key`, only when no worker uses it anymore.

Revoking early interrupts work. A worker that still uses a revoked key gets a `401` error and gives up the session it was serving, so one forgotten process could drop a half-written match report.